Fewer tokens per request looked like an obvious win for an aquarium supply shop's support agent, so the developer is about to switch on every trimming option at once and call the job done.

Quality is the smaller worry: on Claude Platform, removing tokens that never influence the answer rarely costs output quality. Savings are less certain. Not every lever saved money when Anthropic measured it; on an earlier model without preserved thinking, context editing, which clears stale tool results, made a 20-issue triage run cost 73% more.

The levers interact with the prompt cache and with each other. Because the cache is a byte-exact prefix match, a change anywhere invalidates everything after it. The developer should judge each change by its net effect on run cost and use cache diagnostics to confirm that the cached prefix survived it.